A student developer, Arjun, hosts his study-group video app's frontend and its Express.js backend on separate origins and cannot put a proxy in front of them. His page still has to fetch the Zoom Video SDK signature, the JWT that authorizes joining a session. The Video SDK skill in the partner-built Zoom plugin (anthropics/knowledge-work-plugins) recommends a same-origin proxy, and its second option is CORS configuration on the backend:

```javascript
const cors = require('cors');
app.use(cors({
  origin: ['https://your-domain.com'],
  credentials: true
}));
```

Arjun replaces `https://your-domain.com` with his app's own domain. The skill attaches a warning about mixed content: browsers block an HTTPS page from calling an HTTP API. If his site loads over HTTPS while the signature endpoint answers over plain HTTP, the browser will block the request.